Old servers are only a temporary cushion when a settings change fails on a Kubernetes deployment of self-hosted Claude Managed Agents: as soon as they restart, they no longer keep the old settings. An operator therefore verifies the rollout and repairs a failure right away. Following the `helm upgrade`, restart the servers with `kubectl -n cma-server rollout restart deployment -l anthropic.com/role=server`, then run the check, which has a five-minute timeout:

```bash
kubectl -n cma-server rollout status deployment -l anthropic.com/role=server --timeout=5m
```